`S3DeliversInventoryReports` is an `Allow` statement in the bucket policy of Anthropic's Enterprise Frontier Safeguards (EFS) CloudFormation template for a customer-held S3 bucket. It grants the `s3.amazonaws.com` service `s3:PutObject` under `inventory/` and `safeguards-data/inventory/`. Three conditions must hold: the source account is the bucket's own account, the source ARN is the bucket, and the `s3:x-amz-acl` value is `bucket-owner-full-control`.

```yaml
Condition:
  StringEquals:
    aws:SourceAccount:
      Ref: AWS::AccountId
    s3:x-amz-acl: bucket-owner-full-control
  ArnLike:
    aws:SourceArn: {"Fn::Sub": "${RetentionBucket.Arn}"}
```